**Q: `code_execution_20260521` vs `code_execution_20260120`: new runtime?**

No, these two versions of the Claude API code execution tool share the same runtime. What changed is the tool description that Claude reads. In programmatic tool calling (code in the sandbox calling your request's other tools), each Python cell has a 90-second wall-clock limit. The description in `code_execution_20260521` tells Claude about that limit, so Claude can budget long-running cells. Select it through the tool's `type`, shown here for the Python SDK:

```python
tools=[{"type": "code_execution_20260521", "name": "code_execution"}]
```

On Claude Haiku 4.5, programmatic tool calling isn't available, and both versions behave like `code_execution_20250825`.